Grammar compilation, the step in which the API turns a structured outputs schema into a grammar, becomes costly through two schema features on Claude Mythos Preview and models at version 5.5 or lower. Union types, meaning `anyOf` or type arrays such as `"type": ["string", "null"]`, create exponential compilation cost and are limited to 16 parameters per request. Optional parameters are limited to 24 per request, and each one roughly doubles a portion of the grammar's state space.